**Aren't tools in the Claude API only for calling real functions? I have nothing to execute, I just want JSON in a particular shape.**

Tools cover both cases. They serve workflows that run client-side tools and functions, and more generally they can be used whenever you want the model to produce a particular JSON structure of output. A client tool definition in the `tools` array includes an `input_schema`, a JSON schema for the `input` that the model produces in a `tool_use` content block. Describe your target structure there:

```json
{
  "name": "record_ticker",
  "description": "Record the ticker symbol mentioned in the text.",
  "input_schema": {
    "type": "object",
    "properties": {"ticker": {"type": "string"}},
    "required": ["ticker"]
  }
}
```

If the model returns a `tool_use` block for this tool, its `input` holds the JSON you wanted. Sending a `tool_result` block back is optional.